A developer's app summarizes research papers with Claude. To judge a summary, he keeps the eval report open in one window and hunts for the matching PDF in a folder in another.

The Claude API eval hill-climbing workflow, which improves an app round by round against a fixed eval, has a slot for files that go into a case. They are declared on the case's row in `results.jsonl`, the file holding one line per case per repetition. The row gets an `attachments` list:

```json
{ "prompt_id": "case_3", "rep": 0, "prompt": "...full prompt text...",
  "attachments": [{"kind":"pdf","ref":"baseline/inputs/case_3.pdf","alt":"source doc"}] }
```

Here `kind` gives the type, `ref` is the path relative to the flow root, and `alt` is an optional label. The full report viewer renders the paper above the first user turn, so it appears before the conversation about it. The lite report does not render it.